Check whether you could put a plugin back before you take it away from Claude in Slack. One that's limited to a group of members is an example that the API won't re-add once removed, and an organization with restricted changes might find that no removed plugin can be re-added. This caution applies to removals from a Claude Tag Bundle made with the Claude Tag API, a beta that only Claude Enterprise organizations can use.